A desktop administrator deploys managed settings for Claude Code to her company's Windows machines. Many engineers run Claude Code inside WSL on those same machines, so she maintains a second copy of the policy for the Linux side, and the two copies keep falling out of step.

A policy key introduced in Claude Code 2.1.118, on April 23, 2026, fits this setup. With `wslInheritsWindowsSettings`, WSL on Windows could inherit the Windows-side managed settings.

She can add `wslInheritsWindowsSettings` to her policy so that Claude Code under WSL picks up what she already manages for Windows. The key concerns WSL on Windows specifically. Before retiring the duplicate, she should run `claude --version` inside WSL and confirm 2.1.118 or later.